**Creating the Anthropic client only on first use**

Constructing `MCPClient` in the TypeScript Model Context Protocol (MCP) tutorial does not create an Anthropic client. The backing field begins as `null`, and the object is built the first time the code asks for it, then reused. This lazy initialization is done by a getter named `anthropic`:

```typescript
private _anthropic: Anthropic | null = null;

private get anthropic(): Anthropic {
  // Lazy-initialize Anthropic client when needed
  return (this._anthropic ??= new Anthropic({
    apiKey: process.env.ANTHROPIC_API_KEY,
  }));
}
```